An epigenetics lab's data scientist has a file that combines gene expression with accessibility measurements and needs to register both for one model. For multiome RNA+ATAC data, the data preparation reference in the scvi-tools skill of Anthropic's Bio-Research plugin covers the MultiVI model. It notes that RNA and ATAC can be held in separate AnnData objects or in MuData. For MuData, the `.h5mu` file is read with `md.read`, and registration uses `setup_mudata` instead of `setup_anndata`. In the example, `protein_layer` is `None`, and the `modalities` dictionary maps `"rna"` to `"rna"` and `"accessibility"` to `"atac"`.

```python
import mudata as md

mdata = md.read("multiome.h5mu")

scvi.model.MULTIVI.setup_mudata(
    mdata,
    rna_layer="counts",
    protein_layer=None,
    batch_key="batch",
    modalities={"rna": "rna", "accessibility": "atac"}
)
```